**Shortest `allowed_hosts` list in Claude Managed Agents that covers a domain plus all its subdomains?**

Two entries: the bare domain and the wildcard.

```json
{
  "networking": {
    "type": "limited",
    "allowed_hosts": ["example.com", "*.example.com"]
  }
}
```

`allowed_hosts` is the list of permitted hosts in the `limited` (deny-by-default) network policy of a Claude Managed Agents (beta) environment. A bare hostname there matches only that exact host, so `example.com` does not match `www.example.com`. The wildcard form `*.example.com` matches every subdomain of `example.com` but not `example.com` itself. Neither entry includes the other, which is why both are needed. The same list governs which hosts `web_search` and `web_fetch` can reach under `limited` networking.